**Where repeated corrections go in Claude Code**

Correcting Claude Code twice on the same point signals that the point should be recorded. The same holds for knowledge the code hides or distorts: a widespread legacy pattern that shouldn't spread, a live directory that appears dead, the team's error helper, the deploy process, and changes needing migration review. Claude also needs the precise test, typecheck and lint commands, including the single-file test run.

```markdown
# Conventions
- Use the error helpers in src/lib/errors.ts, never throw raw strings
- src/legacy/ is still live but don't copy its patterns into new code
```

All of this belongs in `CLAUDE.md`, while anything Claude can derive from the code stays out.